`has no effect while the Windows registry cannot be read for managed settings` is a Claude Code startup notice about `CLAUDE_CODE_EVEN_MORE_DANGEROUSLY_SKIP_PERMISSIONS`, the variable (v2.1.311 or later) that removes the prompt for critical-path `rm` and `rmdir` commands in `bypassPermissions` mode. The notice means those removals keep their usual prompt or denial. If a later read of the registry succeeds, the variable takes effect with no restart, and destructive deletes can then run unasked. Set it only in an isolated environment whose contents you can afford to lose.